Multipart upload parameters in the Anthropic Go SDK, such as the `File` field of `anthropic.FileUploadParams`, are typed as `io.Reader`. The SDK sends what the reader yields as a multipart form part and takes the part's metadata from methods on the reader. A `Filename()` or `Name()` method supplies the file name, and without either one the name is empty. A `ContentType()` method supplies the content type, and without it the SDK uses `application/octet-stream`. Wrapping the reader in `anthropic.File()` sets both values explicitly.